The `path` in an `input_transformations` entry points to a thinking block that the Claude API's preserved-thinking check dropped from a request in `drop_block` mode. It is a locator and makes a poor identity, because paths shift whenever history is truncated or compacted. To track a dropped block, resolve its `path` against the request body you sent, then key the block by its `signature`. A `redacted_thinking` block is keyed by its `data`. Keying by `path` would count one block again at each new index.